# How to Set Up a First Credit Review with Claude

These steps prepare a loan renewal for analysis in Claude Cowork, before any change is made to the spread (the Excel underwriting model).

1. **Supply the deal documents.** Drag the underwriting workbook, the financial statements and the covenant package into the conversation. Alternatively, give Claude access to the deal folder in the Claude desktop app.
2. **Enable the S&P Global connector.** Look for the entry named "S&P - Deterministic Retrieval". Claude uses it to retrieve filings, multi-year financials and peer spreads for the borrower.
3. **Install both add-ins.** Claude for Excel is where the spread gets updated, and Claude for Word is where the memo gets drafted. The workflow requires both.
4. **Send a prompt that lists the steps and ends with a review gate.**

```text
Acme Manufacturing — $25M revolver renewal, committee Thursday. Walk me through the credit before I touch the spread.

Steps:
  • Pull three years of financials and peer spreads from S&P Global
  • Read the underwriting workbook in the deal folder and flag where ratios trip policy
  • Tell me which assumptions in the model don't match what's in the statements
  • Give me a brief I can take into Excel — cell refs, what to change, why

Show me the exceptions before I touch anything.
```

The closing line puts the policy exceptions in front of you while the workbook is still unchanged. The fourth bullet yields a brief with cell references and reasons, which you carry into Excel afterward.

5. **Keep what worked.** Renewals follow the same loop each cycle. After the process succeeds on one deal, ask Claude to save it as a skill, a reusable set of steps, so that the next renewal in the portfolio runs the same way.